Anthropic's "How to prepare for AI-driven code modernization projects" says that every modernization effort is different in token cost but names four main drivers. The first is how much of the codebase has to be read versus changed. The second is how involved the certificate (the conditions for a correct change) is; in a regulated environment, verification rather than writing the change is usually the larger share. The third is how much new test writing and test repair the certificate demands. The fourth is the reconciliation work caused by other teams merging while the run is in progress.